# Code review: trimming history to the compaction block and three messages

This Python snippet handles responses from the Claude Messages API in an agent that uses async tools and threshold compaction (beta header `compact-2026-01-12`, edit `compact_20260112`, with `pause_after_compaction` set to `true`). It sends requests without `thread`. The `compaction` block is the summary that the API returns at the token trigger.

```python
if response.stop_reason == "compaction":
    block = next(b for b in response.content if b.type == "compaction")
    messages = [{"role": "assistant", "content": [block]}] + messages[-3:]
```

**Comment 1: detect the block itself.** Search the content for the block rather than testing `stop_reason`:

```python
block = next((b for b in response.content if b.type == "compaction"), None)
```

**Comment 2: the trim ignores running calls.** An async tool call can report through several `tool_result` blocks. If the latest one before the `compaction` block has `status: "running"`, the call is unfinished. This code may discard the messages that the API needs to match later results to that call, and the request would then return the `unexpected tool_use_id` error. All original messages must stay before the block, even once the call has ended.

**Comment 3: the slice can separate a result from its call.** One of the last three messages may hold a `tool_result` for a call made earlier than those three. That call needs the original messages as well.

**Requested change.** Run both checks at every compaction, before reassigning `messages`. If either finds something, skip the trim, append the response, and continue the request with the full list:

```python
messages.append({"role": "assistant", "content": response.content})
```

Messages kept for a running call can be dropped at a later block that has a summary and no running call.